Weekend batches at a legal-citation checker run with the office empty, while weekday runs have a paralegal at the screen. The developer wants one piece of Go code in which a risky agent step goes through only if someone or some rule clearly says yes.

For a Claude Managed Agents tool call that paused for a decision, the Go SDK pattern starts from refusal and upgrades it. The `result` variable begins as the deny constant and becomes allow only when `approve`, a function the developer supplies, returns true for `current`, the paused stream event.

```go
result := anthropic.BetaManagedAgentsUserToolConfirmationEventParamsResultDeny
if approve(current) {
    result = anthropic.BetaManagedAgentsUserToolConfirmationEventParamsResultAllow
}
confirmation := &anthropic.BetaManagedAgentsUserToolConfirmationEventParams{
    ToolUseID: current.ID,
    Result:    result,
}
```

That value goes into the `OfUserToolConfirmation` field of an event sent with `client.Beta.Sessions.Events.Send`. On weekends, with nobody attending, `approve` should return false so that the call is denied.